No bill gets approved or paid, and nothing in Ramp gets created or altered, when an accounting firm looks at a client's Ramp account through this Claude plugin. The job of syncing remains with Ramp's own accounting sync. These limits come from the read-only design that the Claude marketplace listing describes for NumbersGame Ramp (Numbers Game – Ramp), the plugin for reading Ramp spend beside QuickBooks Online or Xero books.